# How Claude Code finds and reads web pages

Claude Code splits web research between two built-in tools. WebSearch locates pages, and WebFetch reads them.

A WebSearch call sends a query to Anthropic's web search backend. What comes back is a list of result titles and URLs, without the content of the pages behind them. One call isn't necessarily one search: the tool may issue as many as eight backend searches for a single call.

Claude can narrow the results by host in one of two ways. The `allowed_domains` list keeps only the hosts that it names, and the `blocked_domains` list removes the hosts that it names. A call can carry one list or the other, but not both. Restricting a search to two documentation sites is a job for `allowed_domains`, while leaving out one noisy forum is a job for `blocked_domains`.

If the API is overloaded when the search request arrives, Claude Code retries the request with backoff, which means that it waits between attempts. A call that keeps failing ends in an error result.

Because WebSearch never fetches the result pages, reading one of them takes a follow-up WebFetch call. That request is recognizable on the receiving server, since its `User-Agent` header begins with `Claude-User`. WebFetch also sends an `Accept` header that ranks Markdown above HTML. A server that supports content negotiation, meaning that it chooses a response format from the headers of the request, can therefore answer with Markdown directly.